Microsoft Foundry (hosted on Anthropic) lists 17 Claude models for threshold compaction, and Microsoft Foundry (hosted on Azure) lists 7. Threshold compaction is the feature that summarizes older context automatically once a conversation's input tokens reach a threshold. Both hosting variants offer it in beta through the Messages API, so the difference between them lies in model coverage, and knowing that a deployment is "on Foundry" does not settle whether a given model is supported.